**27 members by default, 31 in total**

Adding `browser_toolset_20260801` to a Messages API request gives Claude 27 of the browser use tool's 31 members. The missing four are disabled by default and appear only after you enable them: `javascript_exec`, `read_network`, `read_console`, and the member for populating a file input. That last one targets the element by reference and must be given at least one file source, either `document_ids` for documents staged by your application or `paths` for files on the executor's filesystem; supplying both is allowed. Its name is `file_upload`, and as a security precaution it should remain off unless required.